# Questions and answers: seeing cost in Claude's usage analytics

**Who can see what Claude is costing the organization?**
Usage analytics, which track team activity, feature adoption and spend in the admin dashboard and allow report exports, are open to Owners and Primary Owners on Team plans and to Owners, Primary Owners and Admins on Enterprise plans. Spend is the one area that Enterprise Admins can't view. An Admin who needs cost figures has to get them from an Owner or Primary Owner.

**Where is cost shown?**
It is on the Analytics Overview page, in the section "How much is Claude costing?". Four analytics appear there: usage limits, spend concentration, total spend and spend by model.

**Which periods can I look at?**
Total spend and spend by model can each be viewed month-to-date, quarter-to-date, year-to-date or over 1 year. The total spend graph plots actual spend together with list price.

**Does a seat-based Enterprise plan see the same thing?**
No. Its spend reports appear only if usage credits have been enabled for the organization. Even then the data is overage spend alone, and anything consumed within seat-based allotments is left out.

**How can I tell whether spend limits are getting in people's way?**
Open Organization settings > Usage and read the "Blocked by a spend limit" section at the top, which shows how spend limits are affecting the organization. It was built for usage-based Enterprise plans. Without usage-based seats, the section is reduced to a current count of members who are blocked or near their limit.